**Same method name, different list type? After switching my Java import to the beta `MessageCreateParams`, `.addUserMessageOfContentBlockParams(...)` still exists but rejects my blocks.**

The method is the right one, and the items are what must change. In the Claude Java SDK, the beta builder from `com.anthropic.models.beta.messages` keeps the name `.addUserMessageOfContentBlockParams(...)`, with no "Beta" in it. Don't rename the call to `addUserMessageOfBetaContentBlockParams`. The list it takes, however, holds `BetaContentBlockParam` values instead of `ContentBlockParam`. An image block looks like this:

```java
BetaImageBlockParam image = ...; // built with BetaImageBlockParam.builder()...build()

.addUserMessageOfContentBlockParams(List.of(
    BetaContentBlockParam.ofImage(image)))
```

Rebuild your blocks with the beta types and send the request through `client.beta().messages()`. The non-beta `ContentBlockParam` belongs to `com.anthropic.models.messages`, the package that `client.messages()` uses.